**Q: We applied the HIPAA configuration this morning and now Cowork seems to be off for everyone. Did we break something?**

Probably not. Applying the HIPAA configuration can turn Cowork off for your organization. That holds for both versions: the unified HIPAA configuration, which is an organization setting on Claude Enterprise plans, and the earlier configuration for Claude Code (local mode) and Cowork (local mode).

Ask an Owner to go to **Organization settings > Cowork** (claude.ai/admin-settings/cowork) and make sure the **Enable for your organization** toggle is on. This is the first step of the check that follows the Primary Owner applying the configuration. Once the toggle is on, quit and reopen Claude Desktop on one managed computer and look for the **HIPAA configured** label in the account menu.